**Is this interceptor line safe to carry over from Java SDK v2?**

*Code review for our move to the Claude API Java SDK release for API version `2026-10-21`. It still compiles, so I'm inclined to approve it:*

```java
request.toBuilder()
    .putHeader("anthropic-version", version)
    .build();
```

Ask for a change first. The request that reaches your interceptor now already has the default `anthropic-version` header, because the client adds it before interceptors run. Calling `putHeader` adds your version as a second value and leaves the default in place. In v2 the default was added by the backend after interceptors, so the line had nothing to collide with. The version to approve uses `replaceHeaders`:

```java
request.toBuilder()
    .replaceHeaders("anthropic-version", version)
    .build();
```